A language-tutoring app keeps notes about each learner so that the agent can pick up where the last lesson ended. After the team moves tool execution onto its own servers, jobs are still claimed without trouble, yet every request for the saved notes is rejected.

The team uses Claude Managed Agents (beta) with a self-hosted sandbox, and the notes live in a memory store hosted by Anthropic. Their worker, the process that claims work items from the queue, sends `ANTHROPIC_ENVIRONMENT_KEY` on every call. That environment service key covers polling the work queue and submitting results, but the memory store endpoints reject it.

Memory store access requires the per-session `secret` (`Secret` in C# and Go) that a claimed work item can carry. The team should forward that value into the sandbox serving the session, and only that sandbox, and use it for memory store requests without logging it.